A product manager sits between two engineers who each insist that their cleanup job comes first. One wants to fix unreliable tests, and the other wants to replace an old library. She needs a common yardstick for jobs that have little in common.

The `tech-debt` skill in Anthropic's Engineering plugin (GitHub repository anthropics/knowledge-work-plugins) scores every technical debt item from 1 to 5 on three factors:

- Impact asks, "How much does it slow the team down?"
- Risk asks, "What happens if we don't fix it?"
- Effort asks, "How hard is the fix?"

Effort is inverted, so lower effort means higher priority. If both jobs receive the same Impact and Risk scores, the one with an Effort of 2 ranks above the one with an Effort of 4. Both proposals get the same three questions, which makes their scores comparable.